A CI job that saves stderr to a log file will find the method, URL and status of any failed Claude API request made with Anthropic's `ant` CLI in that log. Whether the log also holds the error message comes down to the CLI version. Before 2.17.0 the message was printed to stdout, so a stderr-only log missed it. From `ant` 2.17.0 on, the message joins the method, URL and status on stderr, and code that looked for it on stdout has to read stderr instead.